**Knowing when someone shares a screen over Zoom RTMS**

An app connected to a Zoom RTMS stream can be told when participants begin or end screen sharing, provided it subscribes to those notifications. They travel via msg_type 5, according to the RTMS webhooks reference in the Zoom plugin for Claude. The start of a share is reported as `SHARING_START`, and the end of one is reported as `SHARING_STOP`.